**Knowing when a dream's status is settled**

Three of the five lifecycle states of a dream are permanent. A caller polling one of these asynchronous memory-reorganizing jobs in the Claude API's beta Dreams API will see no further status change once it reads `completed`, `failed`, or `canceled`. The other two states, `pending` and `running`, are not final. The type that carries these five values is `BetaDreamStatus`.